Capability, speed and the share of the usage limit consumed all vary with the model that a Claude user picks. Someone weighing those three differences has a lineup of four to consider. Reading through Claude's model menu in order, the names are Fable, then Opus, then Sonnet, then Haiku. Plan and workplace admin settings decide which of these four a given account actually offers.